**A policy plugin option that apps embedding Claude Code can enable**

An app that embeds Claude Code gained the ability, in version 2.1.328, to turn on one of the policy plugin's options. One limit applies to this ability: managed settings set by an admin continue to take precedence over what the app chooses. The option in question is named `allowManagedModsOnly`.